Very old Sonnet integrations aren't listed as their own starting point for an upgrade to Claude Sonnet 5.6. If the application uses the Messages API and runs on a model that predates Claude Sonnet 4, such as Claude Sonnet 3.7, treat it as Claude Sonnet 4 code and follow that model's steps. If the workload is an agent on Claude Managed Agents, use the steps for moving an agent to a new model instead.